"Timeline", "Internal Response" and "Key Contacts" are three parts of the incident brief that the `/brief` skill in Anthropic's legal plugin generates. Timeline is a chronological summary of events based on available sources. Internal Response reports what response activity has already occurred, based on email and chat. Key Contacts names the relevant internal and external contacts identified from the sources that were scanned.